**Q: I've been writing Rust services for years and we standardize on the operating system's TLS stack. Am I stuck with rustls and aws-lc-rs if I use the `anthropic` crate?**

No. The Anthropic Rust crate (public beta) uses the `rustls` feature by default, which pairs rustls with aws-lc-rs as its crypto provider, but it has two alternatives. The `native-tls` feature uses the system's TLS library, which is what you want. The `rustls-no-provider` feature keeps rustls and leaves the crypto provider for your program to install.

To replace the default, disable the default features and name what you need:

```sh
cargo add anthropic --no-default-features --features native-tls,log
```

Add `managed-agents` to that list if you use Managed Agents. Separately, the `http2` feature adds HTTP/2, which applies where the server supports it.